**Briefing: the Studytote plugin for Claude**

*What it is.* Studytote is a plugin listed in the Claude plugin marketplace on claude.com. Its listing says that it covers homework, assignments and exams from a learner's own courses, along with flashcards, quizzes, exam prep and study plans.

*Who it is for.* The listing names university and adult learners aged 18+ as the intended users.

*What it contains.* The plugin has two kinds of component. The first is the Studytote MCP server, the part of the plugin that connects to studytote.com. The second is a set of five study-coaching skills, each of which describes a study task and the occasions on which it applies:

- assignment-coach
- exam-prep
- flashcard-review
- study-coach
- whats-due

*The general tutoring skill.* Among the five, study-coach has the widest description. The listing summarizes it as "How to tutor a student with Studytote." It is meant to be used whenever a student asks for help with any of six things: a course, homework, an assignment, an exam, flashcards or a study plan.

*A condition on study-coach.* A request for help is only one half of the stated trigger for this skill. The listing also requires that the Studytote tools are available. A student's question about a study plan therefore matches the description of study-coach when both parts hold: the topic is one of those listed, and the tools can be used.